**Q: I'm writing error handling for the web search tool in the Claude API beta. Which error codes do I need to cover?**

There are six. The beta Messages reference lists them under the type `BetaWebSearchToolResultErrorCode`:

- `invalid_tool_input`
- `unavailable`
- `max_uses_exceeded`
- `too_many_requests`
- `query_too_long`
- `request_too_large`

Each value is a string. Web search has its own error code type, separate from the one for the web fetch tool, `BetaWebFetchToolResultErrorCode`, which has ten values. The two types share at least `invalid_tool_input`, but a handler built on the six web search codes does not cover web fetch codes such as `url_too_long`.